**Security review question: our Claude Managed Agents scripts can read an API key. Does that weaken human approval of tool calls?**

Yes, if you use Anthropic's TypeScript reference custom tool loop as written. It accepts the first processed `user.tool_confirmation` event for a call as the decision, regardless of sender. That's useful: a second client or an earlier run of your process can approve, and an allow closes a prompt that's still open. It also means a script able to use an API key, a Claude API access token or a self-hosted worker's cloud credentials could approve its own call.

Keep those credentials where scripts can't reach them. When that's impossible, record your user's answer before sending it, and run a call whose permission is `ask` only if your record allows it.